In the Claude Cookbook recipe "Using Haiku as a sub-agent", the sample report that Claude Haiku 5.5 wrote for Apple's Q4 FY23 PDF has a heading called Key Contributors to Changes in Net Sales. Under it, the model wrote "Not reported in this document" and offered no explanations of its own. Its stated reason was that the page images contained only the condensed consolidated financial statements, namely the Statement of Operations, Balance Sheet and Cash Flows.